The first thing `analyze_multiome` does with its data is restrict it to cells found in both modalities. This function, from the MultiVI reference in the scvi-tools skill of the bio-research plugin, intersects the cell names (`obs_names`) of the RNA and ATAC AnnData objects, then subsets each object to that shared set and copies it:

```python
common_cells = adata_rna.obs_names.intersection(adata_atac.obs_names)
adata_rna = adata_rna[common_cells].copy()
adata_atac = adata_atac[common_cells].copy()
```

Gene filtering, peak filtering and model training all come after this step.